The ic-memo skill belongs to the valuation-reviewer agent plugin in Anthropic's GitHub repository anthropics/financial-services. It drafts a structured investment committee (IC) memo for private equity deal approval, synthesizing due diligence findings, financial analysis and deal terms into a professional IC-ready document. The repository's README states that output of this kind is draft work product for review by a qualified professional. Every output is staged for human sign-off, and nothing in the repository constitutes investment advice.